Forty minutes into a Claude Code session, Priya notices that a tool call is misbehaving. She wants Claude to look at what is going on under the hood, and she assumes a record of the whole session already exists.

The bundled `/debug [description]` skill fits, with one catch. It enables debug logging for the current session and troubleshoots by reading the session debug log. The optional description focuses the analysis:

```
/debug my database MCP tool call fails on every query
```

The catch is that debug logging is off by default. Unless Priya launched the session with `claude --debug`, running `/debug` mid-session captures logs only from that moment forward, and the earlier failure is not in them. To have logs from the beginning of a session, she starts it with `claude --debug`.